Getting receipts and other supporting files uploaded and attached to QuickBooks transactions is one task that can be done from within Claude. A second is described on the Claude marketplace as "Automatically fill in your firm-specific reporting template". Both appear among the listed uses of Meridian Connector for QuickBooks, which gives Claude read and write access to QuickBooks Online.